**Q: My one MCP server opens three different MCP Apps in Claude, and they all share the same icon. Can each get its own?**

Yes. An icon declared in the server's `serverInfo` applies to all your apps, so move to the tool level for distinct ones. In your server's `tools/list` result, give the tool that opens each app its own `icons` list. Claude prefers the tool's icon over the server's.

Watch your SDK version: version 1 of the MCP TypeScript SDK (`@modelcontextprotocol/sdk`) doesn't send a tool's `icons` through `registerTool` or `registerAppTool`, so list your server's tools to confirm that the field is present. Declared icons also aren't available in every organization or conversation.